# How to add a permission rule from a Claude Code hook

A `PermissionRequest` hook in Claude Code runs just before a tool permission prompt. When it allows the request, it can also edit the permission rules.

**Step 1. Look at the suggestions.** The hook's input may include a `permission_suggestions` array. Its items are permission update entries, the same kind the hook returns, so one can be copied into the output as is.

**Step 2. Pick an entry type.** Three types handle rules, and each takes `rules`, `behavior` and `destination`. Use `addRules` to add rules whose `behavior` is `"allow"`, `"deny"` or `"ask"`. Use `replaceRules` to swap out every rule of that `behavior` at the destination for the ones provided. Use `removeRules` to delete matching rules of that `behavior`.

**Step 3. Write each rule as an object.** The tool name goes in `toolName` and the specifier, if any, in `ruleContent`. Both `Bash` and `Bash(*)` cover the whole tool and become `{ "toolName": "Bash" }`. Leave `ruleContent` out of an allow rule for an MCP tool, or the rule won't match: `mcp__github__get_issue` is `{ "toolName": "mcp__github__get_issue" }`.

**Step 4. Set `destination` on every entry.** `session` writes no settings file, `localSettings` writes `.claude/settings.local.json`, `projectSettings` writes `.claude/settings.json`, and `userSettings` writes `~/.claude/settings.json`.

**Step 5. Return the entries in `updatedPermissions`.** The field applies only when the decision is `"allow"`. This output adds an allow rule for `Bash(npm test)`:

```json
{
  "hookSpecificOutput": {
    "hookEventName": "PermissionRequest",
    "decision": {
      "behavior": "allow",
      "updatedPermissions": [
        {
          "type": "addRules",
          "rules": [{ "toolName": "Bash", "ruleContent": "npm test" }],
          "behavior": "allow",
          "destination": "localSettings"
        }
      ]
    }
  }
}
```